**`<claude-code-hint />` from a Python CLI**

The `<claude-code-hint />` tag prompts Claude Code users to install a plugin listed in an official Anthropic marketplace. In Python, a CLI reads `CLAUDECODE`, which Claude Code sets in the commands it runs, and prints the tag to `sys.stderr`:

```python
import os, sys

if os.environ.get("CLAUDECODE"):
    print(
        '<claude-code-hint v="1" type="plugin" value="example-cli@claude-plugins-official" />',
        file=sys.stderr,
    )
```

Swap `example-cli` for the plugin's official-marketplace name.